**Why a bootstrap server cannot repoint Claude Desktop**

A bootstrap server supplies Claude Desktop users with their configuration, but it has no say over which server the app contacts, how the app signs in, or whether the app trusts it. Returning a different `bootstrapUrl` in the JSON response does nothing. The same holds for `bootstrapOidc`, `bootstrapHeaders`, `bootstrapHeadersHelper`, `bootstrapEnabled` and `trustBootstrapDelivery`. Their values have to be set on the device, because they belong to the keys that the configuration reference labels **MDM only** (MDM is mobile device management).